**Which data source should I tell Claude to use when I start a quarterly portfolio review?**

Claude Academy's portfolio performance review workflow uses FactSet. The workflow has three phases (Retrieve, Analyze, Create), and Retrieve gathers performance and fundamental data for every holding. The example prompt names the provider and the tickers in its opening words:

```
Using FactSet, retrieve the following for my technology holdings (MSFT, AAPL)
```

The list of metrics you want comes after that opening. Two conditions apply. The workflow assumes that the necessary integrations are already enabled in Claude, and using a provider's data may require a separate subscription or API key from that provider.